**Can I pair notes with tool calls by zipping the two lists together?**

*Claude Opus 5.5, with both my own tools and server tools.*

Zipping will misalign them. On Claude Opus 5.5 and the other models supporting progress updates (beta on the Claude API), a tool call has at most 1 update, and Claude may skip it for any call. The lists can therefore differ in length.

Use position in the `content` array instead. A progress update is a `thinking` block placed directly before the `tool_use` or `server_tool_use` block it introduces, following any reasoning block. For each tool call, inspect the preceding block. With thinking `display: "updates"` and the `thinking-display-updates-2026-08-18` beta, it is that call's update if it is a `thinking` block with text. Otherwise, show no caption for that call.